**Probably a naive worry, but if I enable CloudTrail logging for Claude Platform on AWS, am I handing Amazon or Anthropic a new window into my prompts? And do I ask Anthropic to switch it on?**

No on both counts. AWS CloudTrail is something you configure yourself, inside your own AWS account, so there is no request to send to Anthropic. Enabling logging does not give AWS or Anthropic access to your content beyond what is necessary for billing and for operating the service.

That statement concerns the effect of logging. Anthropic still acts as the data processor for inference inputs and outputs on Claude Platform on AWS, whether or not you have CloudTrail logging enabled.